**Q: What targets does the Claude car insurance support example set for staying on subject and for offering links?**

Staying on subject is called topic adherence. The goal is for 95 percent of responses to relate directly to car insurance or to the customer's specific query.

Offering links is tracked as citation provision relevance, which covers both how often links or sources appear and how relevant they are. The goal is relevant sources in 80 percent of the interactions where additional information could be beneficial. Note the denominator: it counts only the interactions where more information could help, such as a detailed question about electric vehicle coverage, and not every chat.